# Key problems and organization limits in the Claude Tag API

The Claude Tag API is a beta for Claude Enterprise organizations only, and its requests need the header `anthropic-beta: experimental-claude-tag-2026-10-21`. Its access errors all have status `403`, and the code in `error.details.error_code` tells them apart. Two of those codes concern the key.

The key, sent in `x-api-key`, must be an Enterprise Admin API key that belongs to the organization as a whole. Any other kind is refused with `organization_level_scoped_api_key_required`, and the primary owner is the person to ask for a suitable one. The key also needs a scope that matches the request: `read:claude_tag` to read and `write:claude_tag` to change something. Without it, the code is `api_key_scope_missing`.

Three other codes describe the organization rather than the key:

- `claude_tag_writes_not_enabled` means that the organization can only read through this API.
- `remote_sessions_not_enabled` means that the organization isn't enabled to run Claude's sessions in the cloud. It therefore can't add repositories or plugins to a Claude Tag Bundle, and it can't add or update the Bundle's credentials or domain entries.
- `compliance_configuration_restricted` has two causes, described below.

The remedy for all three is the same: ask the Anthropic account team what the organization can change.

The third code comes with the message "this organization's compliance configuration does not let Claude Tag store anything new". Its reach depends on the cause. A restricted compliance configuration, such as zero data retention, blocks every `POST` request, while `DELETE` requests are still accepted. An organization that uses a customer-managed encryption key (CMEK) can receive the same code, but there the API can refuse some requests rather than every `POST`.